A freelance programmer is building a sales report for a bicycle retailer. The owner wants to choose filters, combine orders with products, group results by month and see totals, with the choices expressed as JSON rather than hard-coded. The programmer asks whether one .NET library covers all of that.

The `dynamicwhere` skill, which ships in the DynamicWhere.ex plugin in the Claude marketplace, describes what the DynamicWhere.ex library offers. According to that description, the library provides JSON-driven dynamic filtering, sorting, paging, joins, grouping and aggregation over `IQueryable` and EF Core (Entity Framework Core). The owner's requests map onto that list: filters to filtering, combining orders with products to joins, monthly buckets to grouping and totals to aggregation. The skill itself is an API reference for the library and its Policies packages.